An IT administrator at a law firm is setting up a partner's new laptop and needs to know which folder holds the partner's client files from the legal AI plugin, including finished engagements.

The privacy-legal plugin in Anthropic's claude-for-legal repository keeps all matter data, meaning the files for each client or engagement, under one directory:

```
~/.claude/plugins/config/claude-for-legal/privacy-legal/
├── CLAUDE.md
└── matters/
    ├── <slug>/
    └── _archived/
        └── <slug>/
```

`CLAUDE.md` at the top holds the practice-level profile. Each open matter has its own folder at `matters/<slug>/`, where the slug is the matter's short name. Closed matters sit in `matters/_archived/<slug>/`, where they are readable but not active. The administrator will find the profile, the open matters and the archived matters all beneath that single path.